Four tools make up the toolset of one Claude marketplace server for US government contracting data. An AI agent connected to it has `resolve`, `search`, `search_opportunities` and `get_details` available. The server offering these four is Tango, whose marketplace listing says that it gives AI agents access to federal procurement competitive intelligence and shows the tool names under the heading "Tools."